`client.beta.messages.stream(..., betas: [...])` is the streaming call for beta features in the Claude API Ruby SDK. The `betas:` array names the betas for the request. The stream it returns has the same helpers as the one from the non-beta `client.messages.stream`, among them `stream.text` for incoming text and `stream.accumulated_message` for the finished message.

```ruby
# stream comes from client.beta.messages.stream(..., betas: [...])
stream.text.each { |text| print(text) }
message = stream.accumulated_message
```